**Storing Managed Agents vault secrets on Google Cloud**

To move the secrets of new vault credentials into Google Cloud Secret Manager, a self-hosted Claude Managed Agents server needs a project and a reserved name prefix. A Google Cloud project has both an ID and a number, and the server's `project` setting takes the ID, such as `my-project`. The prefix can look like `cma-server-prod--`. Both sit in the `secret_store` section of the settings file, whose `type` is `gcp_secret_manager`:

```yaml
secret_store:
  type: gcp_secret_manager
  project: my-project
  prefix: cma-server-prod--
```